Data cubes in ASM JSON are multi-point data such as time series and spectra. The flattening guide of the instrument-data-to-allotrope skill (Anthropic's Bio-Research plugin) says they need special handling and gives three options. The first expands to rows, one per point:

```csv
sample_id,time_seconds,absorbance
Sample_A,0,0.100
Sample_A,60,0.125
Sample_A,120,0.150
```

The second is wide format, with measurements as columns:

```csv
sample_id,abs_0s,abs_60s,abs_120s
Sample_A,0.100,0.125,0.150
```

The third keeps a JSON array in one cell, which some systems support:

```csv
sample_id,absorbance_timeseries
Sample_A,"[0.100,0.125,0.150]"
```